# Forking sessions in the Claude Agent SDK

In the Claude Agent SDK, a session is the conversation history that accumulates while an agent works: the prompt, each tool call, each tool result and each response. Forking takes an existing session and produces a second one. The new session begins with a copy of everything in the original's history and then diverges. It receives a session ID of its own, and neither the ID nor the history of the original changes. From then on there are two independent sessions, and each can be resumed separately.

The purpose of a fork is to try another approach while keeping the first line of work. Suppose an agent has analyzed an auth module and the conversation is heading toward a JWT refactor. A developer who wants to see what OAuth2 would look like can fork the session and ask for an OAuth2 outline in the fork. The fork already contains the earlier analysis, and the original session remains available to carry on with JWT.

A fork has one boundary that is easy to miss. Only the conversation history branches. The filesystem does not. When a forked agent edits a file, the edit is real, and every session working in that directory sees it, including the original. Branching and reverting file changes is the job of file checkpointing, a separate feature that snapshots and reverts the changes an agent made.

Repeated forking leaves an application with several IDs to tell apart. Both SDK languages have functions that look up or change an individual session: `get_session_info()`, `rename_session()` and `tag_session()` in Python, and `getSessionInfo()`, `renameSession()` and `tagSession()` in TypeScript. Renaming gives the JWT and OAuth2 sessions human-readable titles, and tagging organizes them into groups.